# Design note: logging the outcome of skill releases on Google Cloud (Anthropic managed)

**Goal.** Our release job uploads a new version of an existing skill with the beta Create Skill Version method and records what happened.

**Request.** On Google Cloud (Anthropic managed), the URL contains the project and workspace, and gcloud supplies the access token:

```bash
curl https://claude.googleapis.com/v1/projects/$ANTHROPIC_GOOGLE_CLOUD_PROJECT/locations/global/workspaces/$ANTHROPIC_GOOGLE_CLOUD_WORKSPACE_ID/invoke/v1/skills/$SKILL_ID/versions \
    -H 'Content-Type: multipart/form-data' \
    -H 'anthropic-version: 2026-10-21' \
    -H "Authorization: Bearer $(gcloud auth application-default print-access-token)" \
    -F 'files[]=@/path/to/file'
```

**On success.** The method returns a `BetaSkillVersion` object. A sample 200 response holds `id`, `name`, `description`, a `created_at` timestamp such as `2024-10-30T23:58:27.427722Z`, a `skill_id` such as `skill_01JAbcdefghijklmnopqrstuvw`, and `type` set to `"skill_version"`. The job writes `id`, `skill_id` and `created_at` to the release log.

**On failure.** The job logs the HTTP status together with `error.details.error_code` from the response body, since that field identifies the errors particular to this method. Six values are defined:

| `error.details.error_code` | HTTP status |
|---|---|
| `cmek_context_unavailable` | 503 |
| `storage_quota_exceeded` | 400 |
| `organization_on_hold` | 400 |
| `cmek_key_network_blocked` | 400 |
| `cmek_key_disabled` | 400 |
| `claude_code_key_creator_not_member` | 400 |

**Decision.** The handler branches on the error code, because a status of 400 could stand for any of five of these codes. It also keeps a default branch that saves the whole response body. That branch is needed because the general HTTP errors, which any method can return, remain possible in addition to the six codes in the table.